**Fountain and Claude: what numbers did they actually report?**

Anthropic's case study on Fountain, the frontline workforce management platform, reports figures for screening, onboarding and conversion. Manual screening effort fell by 50%. Onboarding workflows saw time savings of 30–40%. Candidate conversion rates showed a 2x increase with AI-enabled workflows. All three are results that the case study attributes to Fountain's use of Claude, and the conversion figure is tied specifically to workflows that have AI enabled.